**Q: Building an on-call flowchart for model gateway incidents on self-hosted Claude Managed Agents. What should the first branch be?**

Branch on which turns fail. The model gateway sits between your server and the model, and its failures show up in two patterns.

When every turn fails, the suspects are the gateway's address, its credential, a request that the gateway partly refuses, or a gateway that refuses streamed calls while streaming is on.

When only long replies fail, add a second branch on whether your replies stream. If they do, suspect buffering in the gateway. If they don't, suspect read timeouts on the gateway or its proxies that are too short for a long model call.